Kenji is a frontend engineer who has just been assigned a security bug. His usual routine means reading the report in one tab, puzzling over it, patching in his terminal, and then forgetting to go back and close it.

Claude Security, Anthropic's vulnerability-finding product, is available as an MCP connector in Claude.ai and Claude Code, which puts its findings within reach of a Claude session. An engineer can pull up a finding, ask Claude about it, start the fix, and mark it resolved, all in the same session. Kenji could do the whole sequence from Claude Code. Anthropic announced the connector on October 21, 2026, as part of the version of Claude Security that is in public beta for Claude Enterprise customers.